**What fields come back from the work stats endpoint?**

*Building a dashboard for a self-hosted Claude Managed Agents environment. I need the response shape of the queue statistics call before I write the parser.*

`GET /v1/environments/{id}/work/stats` returns an object whose `type` is `"work_queue_stats"`, along with four other fields:

```
{type:"work_queue_stats", depth, pending, oldest_queued_at, workers_polling}
```

Your parser should therefore expect `depth`, `pending`, `oldest_queued_at` and `workers_polling`. The SDK method `client.beta.environments.work.stats(environment_id)` and the CLI command `ant beta:environments:work stats` are the equivalent ways to fetch it. Have the dashboard authenticate with `x-api-key`, send the `managed-agents-2026-04-01` beta header, and run somewhere other than the worker host.